Anjali maintains a script that pulls Claude for Government activity for six organizations, one at a time, and stitches the results together. She wants a single credential that sees all of them.

A tenant-level Compliance API key does that. Release 2026.09.11.1 added these keys, which tenant administrators could create, list, and revoke on the tenant portal's **Compliance API keys** page under Settings. A tenant-level key returns the events of every organization in the tenant together with tenant-level activity, so Anjali asks a tenant administrator to create one.

Two later changes affect her. Release 2026.10.14.1 limited the Compliance API to the most recent 30 days of activity. Release 2026.12.16.1 renamed the page **Admin API keys** where tenant usage keys (in beta) are available, and the creator there chooses what each new key can read.